When `benchmark.json` is put together manually, it still has to match the exact schema that the results viewer expects. Order matters too, with every with_skill version listed ahead of the baseline it is compared against. Claude finds the schema in `references/schemas.md`, which belongs to the skill-creator skill for creating and measuring skills in Anthropic's claude-plugins-official GitHub repository.